**Unused refresh tokens in MCP authorization**

A refresh token issued to a client without `refresh_token` grant support never gets used, yet the Authorization Server still has to track it, and it may become a security risk if it leaks. Wasted server resources and leak exposure are the grounds on which the Model Context Protocol (MCP) community advised against issuing refresh tokens to such clients. The argument appears in the rationale of SEP-2207, titled OIDC-Flavored Refresh Token Guidance and created on 2026-02-04.